Visitors at a science museum kiosk type questions and walk away if the screen looks idle. The kiosk streams from Claude Sonnet 5.6, and its developer has faked activity with a timed progress bar and rotating slogans unrelated to the question.

On Claude Sonnet 5.6 and Claude Opus 5.6, a thinking summary arrives only after the reasoning ends, so summaries can't fill the wait. Two Claude API features, both in beta, give real feedback during a stream:

- An estimated token count, streamed while Claude thinks, shows progress and can replace the fake bar.
- Thinking titles show what Claude is working on. They are requested in place of summaries by setting `display` to `"titles"` in `thinking`.

Titles reach streaming requests only, and not every block gets one, so the screen needs a fallback.